**Describing a text field with limits and a starting value**

Leila runs a newsletter tool, and people keep entering one-letter replies or whole sentences where her server expects an email address. She'd like the form field itself to state what belongs there.

Her server asks through form-mode elicitation, the Model Context Protocol (MCP) request `elicitation/create` that collects non-sensitive input in a client form. In specification 2026-07-28, a text property is a `StringSchema`. Only `type: "string"` is required. The optional fields are `title`, `description`, `minLength`, `maxLength`, `format` and `default`. An email field using all of them reads:

```json
{
  "type": "string",
  "title": "Display Name",
  "description": "Description text",
  "minLength": 3,
  "maxLength": 50,
  "format": "email",
  "default": "user@example.com"
}
```

Leila replaces the placeholder title and description with her own wording and adds the object under `properties` in her `requestedSchema`.